**Is there a shell one-liner for getting a file's Claude token count? I'd rather not write a script for a quick check.**

The `ant` CLI handles this with `ant messages count-tokens`, its command for the Claude API's token counting endpoint. For a file named `CLAUDE.md` in the current directory, run:

```sh
ant messages count-tokens --model claude-opus-5-6 \
  --message '{role: user, content: "@./CLAUDE.md"}' \
  --transform input_tokens -r
```

The `--message` value is a user message whose content references the file as `@./CLAUDE.md`. The `--transform input_tokens` option selects the count from the response. Use `--model` to name the Claude model you will use for inference, here `claude-opus-5-6`, because token counts are specific to each model.